Two routes lead to the Claude page in the Google Cloud console. Right after purchase, the route goes through Google Cloud Marketplace: once you have clicked **Subscribe** on the listing and finished buying, return to that listing and click **Manage on Console**. Afterward, a direct address works, https://console.cloud.google.com/agent-platform/claude-platform, followed by selecting the project and then **Anthropic managed**. The listing to look for is titled **Claude Models on Google Cloud (Anthropic managed)**, which is the Anthropic-run Claude API.